**Wildcard domain entry doesn't match the bare domain**

*I allowed `*.example.com` in Claude Tag. Surely that includes `example.com`? Claude says it's still blocked.*

It doesn't include it. A domain entry in Claude Tag has to match the exact host being requested. The wildcard `*.example.com` covers subdomains but leaves out `example.com` itself, and `www.example.com` counts as a different host from `example.com`. Add an entry for the bare name if Claude needs it.

Also check whether the request ended up somewhere else. A page may redirect, load from a CDN, or send Claude to a sign-in host, and each of those hosts needs to be allowed as well. Claude names the host it was blocked on in the thread, so compare that name with your entries.